A front-end developer spends an afternoon in a Code session on her laptop, with Claude consulting one documentation website again and again. She doesn't want to approve page after page, and she doesn't want the site saved permanently either.

The built-in browser in Claude Desktop on third-party (3P) has a choice in between. **Allow for this session** covers the site in that session for up to 24 hours. In Claude Desktop 19.28495.1 or later, in a Code session on the device, the question about most sites offers it in place of **Allow once**, which covers only the one page. She selects it when the question appears.

One administrator setting changes what she sees: where `mcpPersistentAlwaysAllowEnabled` is `false`, the question about a site offers **Allow once**. After approval, Claude can also use pages behind her sign-in on that site.